A Claude Enterprise parent organization, the one that centralizes identity, SSO and SCIM for its tenant, is absent from Claude Console (`platform.claude.com`). It carries no workloads and holds neither Claude API keys nor Admin API keys. When setting up the Compliance API for Claude Enterprise, create Compliance Access Keys under **Organization settings** in claude.ai, since Claude Console is not where they are made.